The Compliance API is one of two ways that a security team on a Claude Enterprise plan can see what happens in the Claude add-ins for Microsoft 365 (Excel, PowerPoint, Word, and Outlook). Through it, the team can review add-in sessions. Alternatively, the team can stream add-in activity to the organization's own OpenTelemetry collector. Anthropic described both controls on December 16, 2026.